**How do I push our LLM gateway address to every developer's Claude Code at once?**

*We have 200 laptops and I don't want to email out export commands.*

Use a managed settings file, a settings file that administrators deliver centrally to developer machines. Push it with MDM, registry policy, or configuration management. The environment variables belong in the file's `env` block, and `apiKeyHelper`, the command that fetches the gateway key, sits beside that block:

```json
{
  "env": {
    "ANTHROPIC_BASE_URL": "https://llm-gateway.example.com"
  },
  "apiKeyHelper": "/usr/local/bin/get-gateway-key"
}
```

`ANTHROPIC_BASE_URL` points Claude Code's model requests at your gateway. If your setup calls for conditional variables, such as `ANTHROPIC_CUSTOM_HEADERS` for a tenant or routing header that the gateway demands on each request, add them to that same `env` block.